**Q: Can our people see what a session costs while they work in Claude Desktop, or only on the Usage page?**

**A:** They can see it while they work if `inferenceModelPricingEnabled` is on. Claude Desktop v4.16336.0 (2026-11-03) changed this third-party (3P) setting so that each session's estimated cost shows above the message box in Cowork, Chat and Code, and not only on the Usage page. One exception applies. Where `sessionStatusLine` is set, the line printed by its program shows in that spot instead of the estimated cost.